Claude's built-in browser lives in the side panel of Claude Desktop on macOS, Windows, and Linux (beta), yet browser tasks don't have to begin there. Users can also start them from the web or from their phone. For the built-in browser to be available on web and mobile, the desktop app has to be open and online.